A Python developer argues in code review that her server is safer left alone. Its identifier travels in a header that users never see, whereas the proposed replacement would be visible in conversations.

The record of SEP-2567 (created 2026-03-11, Final status), which replaces Model Context Protocol (MCP) sessions with explicit state handles, undercuts that argument. Session IDs were already capability-bearing. The SEP reported that the MCP Python SDK's stateful session manager routed by `Mcp-Session-Id` alone, without verifying that the authenticated identity on the request matched the one that created the session. A leaked session ID therefore allowed hijack by any other authenticated principal (python-sdk issue #2100).

The advice to validate `(id, auth_context)` on every call applies equally to session IDs and to handles, the server-minted identifiers a model passes between tool calls. She needs that check whether she stays on the older protocol version or migrates.